To open a Zoom video session from a React component and close it on cleanup, both calls need the same container div, held in a ref named `containerRef`. The join call goes in the body of `useEffect` and the close call in the function it returns, with `jwt`, `sessionName` and `userName` as dependencies. This is the React pattern for the Zoom Video SDK UI Toolkit (imported as `uitoolkit`) in Anthropic's knowledge-work-plugins Zoom plugin.

```jsx
const containerRef = useRef(null);

useEffect(() => {
  const config = {
    videoSDKJWT: jwt,
    sessionName,
    userName,
    sessionPasscode: "abc123",
    featuresOptions: { video: true, audio: true, leave: true },
  };

  if (containerRef.current) {
    uitoolkit.joinSession(containerRef.current, config);
  }

  return () => {
    if (containerRef.current) {
      uitoolkit.closeSession(containerRef.current);
    }
  };
}, [jwt, sessionName, userName]);

return <div ref={containerRef} style={{ height: '600px' }} />;
```